Suppose you want Claude Code signed out while your browser, phone and desktop app stay logged in to your Claude account. The option to log out of all active sessions goes too far for this, since it ends the sign-in on every device. The targeted approach is to remove Claude Code's authorization token instead, which logs out Claude Code and nothing else.